**OAuth**, labeled **Sign in now** in some forms of Claude's **Add custom connector** dialog, requires every user to complete the remote MCP server's OAuth flow before using the connector. **Sign in when needed** defers that step: Claude connects with no credentials and prompts a user to sign in when the server asks for it. Some forms of the dialog don't list **Sign in when needed** among the choices. In that case, pick **OAuth**, then open the three-dot menu under **Other options** and turn it on there.